Multiple Claude accounts associated with one email address call for an extra detail in a deletion request. When contacting Anthropic's support team, the user must specify which of those accounts should be deleted. Contacting support is required for deletion in some scenarios, and the user's account settings note it when it applies. Each deletion is permanent.